Safety-related review, product support and incident response are examples of internal processes for which Anthropic may process an organization's data on Claude Team and Enterprise plans. An admin answering "who can see our conversations?" should therefore cover Anthropic as well as colleagues, administrators and outsiders. For the details of this processing, the document to review is Anthropic's Data Processing Addendum.